Never started and started too early are the two outcomes that leave dependent tool calls incomplete when Claude sends several in one Claude API turn. A call never starts if the application runs the batch in order and quits after an earlier failure. A call starts too early if the batch runs in parallel and the step it needs is unfinished; here the application passes along the error the tool naturally produced, and a model such as `claude-sonnet-5-6` requests that call again in its following turn. Both outcomes are reported with a `tool_result` block marked `is_error: true`.